Testers at an indie game studio describe visual glitches in words, because the bug-triage bot built on Claude was only ever given text. Reports such as "the wall looks wrong near the door" lose most of what the tester saw, while the screenshots sit unused in the tracker.

Vision in the Claude Messages API closes that gap: a single request may hold pictures alongside text, so the bot can pass the screenshot together with the tester's note. Four media types are supported:

| Format | Media type |
| --- | --- |
| JPEG | `image/jpeg` |
| PNG | `image/png` |
| GIF | `image/gif` |
| WebP | `image/webp` |

The developer places an `image` block and a `text` block in the user message's `content` list. Captures saved as PNG go in as they are, and anything outside these four formats should be converted to one of them first.